**Multiagent setup on Bedrock: researcher agent now requires approval, yet fresh coordinator sessions let it act freely. Bug?**

That's expected until the coordinator is updated. In Claude Managed Agents on Amazon Bedrock (beta), a coordinator lists the agents it works with, and an `always_ask` change to a listed agent doesn't reach the coordinator's new sessions until the coordinator names that agent's new version.

Two things matter in the update. It replaces the agent list, so send every agent, not only the researcher. It also needs the `version` (C#, Go: `Version`) of each other entry preserved, because an entry with no version moves to that agent's latest version. Coordinator sessions that already exist aren't reached by the update either, so archive them and start new ones.